**Is it fine to mount my home directory into the desktop container so Claude can grab a file? My script runs in there too.**

Change both. Unless the machine is a throwaway, the desktop behind the beta computer toolset (Claude Python and TypeScript SDKs) belongs in a dedicated container or VM for each session, running with minimal privileges. That environment should hold no credentials and have no host mounts, which rules out mounting your home directory. Install just the applications that the task needs.

Your script has to move as well: run the code that calls the Claude API outside the container or VM. The SDK doesn't set up this isolation for you, so it falls to your deployment.